**Q: Telemetry is only metrics, so no prompts end up in our collector from Claude Code or Cowork, correct?**

That holds by default for Claude Code but not for Cowork. Both can send OpenTelemetry export, which is operational telemetry delivered to your observability stack, and their defaults differ.

Claude Code's telemetry is operational data by default. It has a documented opt-in for logging prompts, so prompts appear if your engineering team turns that on. Cowork's export includes prompt content by default, and you should filter it in your collector if your policy requires that.

For either product on Claude Enterprise, the Compliance API remains the record to rely on for conversation content.